**Which timestamp should a scheduled Security posture rule use for its window?**

*I've always windowed detections on event time. For Compliance API Activity Feed activities that means `created_at`, right?*

Not for choosing what each run looks at. An activity can arrive late, so a window on `created_at` can pass over one that reaches your SIEM after the run covering its time has finished. Unless a rule says otherwise, run it over the time since its last completed run, measured by when you stored each activity.

Anthropic's sample Security posture rules call that time `stored_at`. It is not an Activity Feed field; it is a name for a timestamp on your side. The sample queries leave this range out, so add it when you implement them in your SIEM.